**I connected an MCP server that's supposed to include skills. Where do they show up in Claude Code, and how do I actually run one?**

Type `/` at the prompt to find them. That works in the terminal, in VS Code, and in the Desktop app's Code tab. In the terminal or VS Code, running `/skills` is another way to find them.

There are two ways to use a skill from an MCP server: ask Claude to use it, or type the skill's name as a command. For instance, `/docs:pdf report.pdf` runs the `pdf` skill from a server you added as `docs`. MCP skills require Claude Code v2.1.331 or later, and those from claude.ai connectors require v2.1.347 or later.